Reviewing orders and customers, managing inventory, creating discounts and pulling analytics for a Shopify store each have matching tools available to Claude:

```
list-orders
get-order
list-customers
get-inventory-levels
set-inventory
create-discount
run-analytics-query
```

The first two concern orders, the third customers, the next two inventory, the sixth discounts and the last analytics. They are provided by the Shopify plugin in the Claude marketplace.